**A baseline template to measure against**

Before you can tell whether a prompt for Claude is getting better, you need a starting version to work from. A short template with a slot for the input is enough, such as this Python f-string whose `{question}` slot receives the user's question:

```python
prompt = f"""
Please answer the user's question:

{question}
"""
```

Writing such a baseline is the first step, drafting the initial prompt, of the prompt evaluation workflow taught in the Claude Academy course on Claude with Amazon Bedrock.